A developer at a dental-scheduling company copied a sample that subscribes a URL to Anthropic's alerts, ran it, and received nothing for weeks. He had wanted to hear about encryption key trouble, but the sample listed `user_profile.enforcement_action_opened` and `user_profile.enforcement_action_resolved`.

Anthropic doesn't send those two user profile events. With organization webhooks (beta on the Claude API), an endpoint receives the types named in `enabled_events`, so he needs the key events. In the Python SDK, with an Admin API key:

```python
import anthropic

client = anthropic.Anthropic()

endpoint = client.beta.organization.webhooks.create(
    url="https://example.com/anthropic-webhooks",
    name="Key alerts",
    enabled_events=[
        "external_key.failed",
        "external_key.recovered",
    ],
)

print(endpoint.id)
```

The response holds the new endpoint plus its `signing_secret`, which he should store securely for verifying deliveries. Two enabled endpoints can't share a URL, so he must disable or delete the old one first, or pick another URL.